**Changing or removing a session's budget cap**

A session's budget cap in Claude Managed Agents (beta), its limit on spend at public list prices, can be edited later in two ways: you can change it, or you can remove it. Removal is one-way, since that session will not accept a new cap afterward. Both options exist only for sessions that were given a budget at creation. A session created with no budget cannot have one added later.